Three-segment billing applies when a Claude API request mixes 1-hour and 5-minute prompt cache TTLs. `A` is the token count at the last cache hit, or 0 with no hits. `B` is the count at the last 1-hour `cache_control` block after `A`, or equal to `A` if there is none. `C` is the count at the last `cache_control` block. Charges are cache reads for `A`, 1-hour writes for `(B - A)` and 5-minute writes for `(C - B)`. A hit on a 5-minute entry does not count toward `A` when a 1-hour block after it misses.